**Pinning a skill version for a Managed Agents agent**

An agent defined in Terraform gets the latest version of a skill unless a version is pinned. Deleting a pin later does not by itself change anything, since the current value is kept; however, an edit to that list entry, or a move to another position, can reset it. The pin is the String attribute `version`, which Anthropic's `anthropic_beta_agent` resource offers on `skills.anthropic` and on `skills.custom` alike.

```terraform
# No version given, so it defaults to latest (ID truncated)
skills = [{ custom = { skill_id = "skill_01XJ5..." } }]
```